# Code review: task handlers for a Python Agent SDK todo display

The submitted code mirrors Claude's todo list from `TaskCreate` and `TaskUpdate` tool calls in a `claude_agent_sdk` session. The session runs on Claude Sonnet 4.6, which has the Task tools by default in Claude Code v2.1.268 and later. `self.tasks` maps task IDs to tasks, `self.pending_creates` holds `TaskCreate` calls that await their result, and `display_progress()` redraws the list.

```python
def on_update(self, block):
    task = self.tasks[block.input["taskId"]]
    task["status"] = block.input["status"]

def on_result(self, block, tool_use_result):
    create = self.pending_creates.pop(block.tool_use_id)
    self.tasks[tool_use_result["task"]["id"]] = create
```

**ID lookup.** Only `taskId` is read. Fall back to `id` and then `task_id`, and drop the call when all three are unset.

**Unknown tasks and absent fields.** Ignore IDs that were never recorded, and overwrite `status` only when the input has one.

**Deletion.** A `status` of `"deleted"` means the task should leave the dict, followed by a redraw. Here it would stay.

**Active label.** The label for work in progress is never updated. Accept both `activeForm` and `active_form`, in `TaskCreate` input as well as `TaskUpdate` input.

**Results.** `on_result` breaks on results from other tools. Skip when no create is pending, when `block.is_error` is true, or when the output has no ID. New tasks should start as `"pending"`.

```python
def on_update(self, block):
    task_id = (
        block.input.get("taskId")
        or block.input.get("id")
        or block.input.get("task_id")
    )
    if not task_id:
        return
    if block.input.get("status") == "deleted":
        self.tasks.pop(task_id, None)
        self.display_progress()
        return
    task = self.tasks.get(task_id)
    if not task:
        return
    if block.input.get("status"):
        task["status"] = block.input["status"]
    active = block.input.get("activeForm") or block.input.get("active_form")
    if active:
        task["activeForm"] = active
    self.display_progress()

def on_result(self, block, tool_use_result):
    create = self.pending_creates.pop(block.tool_use_id, None)
    if create is None or block.is_error:
        return
    task = (tool_use_result or {}).get("task") or {}
    if not task.get("id"):
        return
    self.tasks[task["id"]] = {**create, "status": "pending"}
    self.display_progress()
```